**IT help desk FAQ: Claude Desktop in a HIPAA-enabled Enterprise organization**

These answers apply to Claude Enterprise organizations on the unified HIPAA configuration, the organization setting under which the Business Associate Agreement (BAA) with Anthropic can cover chat, local Claude Code and Cowork, and several cloud features.

**How does a member check coverage in Claude Desktop?**
The member restarts the app and looks at the title bar for a HIPAA configured label.

**A Mac user restarted and sees no label. What now?**
On a Mac, the label is visible once the sidebar is open.

**Does the label mean that the unified HIPAA configuration is applied?**
No. It confirms local coverage only, so it can't be used as evidence that the organization-wide move has happened.

**Where does local session data live?**
On the member's computer. That is true of Cowork (local mode), which is Cowork in Claude Desktop, and of Claude Code (local mode), which is Claude Code in the terminal and in the Code tab.

**Who secures and deletes that data?**
Your organization does. The configuration supports your HIPAA obligations under the BAA, but protecting and removing session data on members' computers is your responsibility.

**Who answers questions about the BAA, the Implementation Guide, or the configuration?**
Your Anthropic account team. Organizations that don't have one should contact Anthropic's support team instead.

**Can a ticket include a sample of the problem session?**
Only if it holds no protected health information (PHI). A support request must not include PHI.